Photographed forms waiting to be turned into data, or a dashboard chart that needs explaining, are jobs for Claude's image understanding, known as vision. Claude can interpret the chart and extract the form's content, though its interpretations should be reviewed and verified, especially in high-stakes use cases. For advice on doing such tasks well, a developer can turn to the tips and best-practice techniques gathered in the multimodal recipe of the Claude cookbook: https://platform.claude.com/cookbook/multimodal-getting-started-with-vision.